"Create endpoints" is the name of the more tightly limited category of operations in Claude Managed Agents (beta). An organization may send these endpoints 300 requests per minute. The category includes, as examples, the endpoints that create agents, the endpoints that create sessions and the endpoints that create environments. The other category, read endpoints, has the higher allowance of 1,200 requests per minute. Spend limits and usage-tier rate limits at the organization level apply in addition.